A bike-share operator inherited an agent that rebalances docking stations with two helpers and a second model it asks for guidance. The new maintainer wants the guidance gone and the helpers kept, and notices that the agent's `multiagent` block says `coordinator`.

That is the older multiagent type in Claude Managed Agents (beta). On it, the advisor, the model that the primary thread consults mid-turn, is an entry in the block's `agents` list. To remove it, the maintainer updates the agent by sending the `multiagent` block again, still of type `coordinator`, with both helpers listed and the advisor entry left out. Had the advisor been the only entry, the update would send `"multiagent": null`. The `multiagent_20261001` block with `"advisor": {"type": "disabled"}` should not be sent to this agent, because changing the type replaces the whole block and drops the `agents` list.